**Q: Checking my reading: if a plant has no routing data at all, the claude-for-manufacturing consolidated dataset leaves the tab out instead of writing a blank one?**

Your reading is right. The `routings` tab normally holds one row per part, revision and operation, and the `quote-build` skill uses it to derive machine hours. Where no routing source exists, the tab is absent from the workbook and the report names it as missing, so the lack of data is a named gap. A blank tab is avoided because of what it would communicate: an empty `routings` tab would read as "this part has no operations," and that statement is false.